Explicit approvals are the recommended way to tell Claude Fable 5.2 to proceed. Where a person might type "continue", send "go", or react with a thumbs-up, the message should spell out the action being authorized and where it applies. A suitable reply looks like this:

```text
Yes, run the migration on the staging database
```

The same advice covers any message that asks Claude Fable 5.2 to keep going on a task: name the exact work you want rather than sending a bare go-ahead.